**Check the models first, then the SDK upgrade**

Getting automatic end-customer attribution on Claude on Amazon Bedrock (`bedrock-runtime`) may call for a newer SDK, but some models need an earlier SDK version, so find out which ones before changing anything. If you stay on an older release, adding the user profile ID is up to you; otherwise requests go unattributed. If you move to the newest release, the ID is passed just as with the `bedrock-mantle` client. The client concerned is `AnthropicBedrock`.